To avoid paying for a database, network administrator Hye-jin considers cookies that send each user's follow-up answer back to the server that took the original tool call.

The Model Context Protocol (MCP) proposal SEP-2322 (Multi Round-Trip Requests, created 2026-02-03) calls this statefulness in load balancing and says it is often cheaper than a persistent storage layer. It has drawbacks, though. The load balancers need special configuration and behavior that is often difficult to manage. Normal balancing models break, so load becomes uneven and the service costs more to run. Clients need special behavior to propagate the cookies. The tool must still match the elicitation (the server's question to the user) with the ongoing call, although the MCP SDKs had some code for that.

SEP-2322 proposes a mechanism without stateful routing. It is Final and historical, so Hye-jin should follow the current MCP specification.